The only engineer at a small online bookshop has a mixed list for the afternoon: look through the order data, tidy some collections, add a database user for a new hire, and adjust who can reach the cluster over the network. The shop runs on MongoDB Atlas, and he would like to work through the list with Claude.

The MongoDB Atlas (Managed MCP) plugin in the Claude marketplace covers each item. He signs in with his Atlas account. According to the plugin's listing, he can then explore data, manage collections, optimize queries, and generate code that follows MongoDB best practices. He can also manage Atlas resources such as clusters, projects, database users, and network access, which accounts for the new hire and the network change. The plugin connects only to Atlas clusters, through the Atlas Managed MCP Server.